**Questions and answers: model, scaffold and configuration in an eval audit**

*Where do these checks come from?*
They come from the harness design part of `references/audit.md`, the Phase 1 checklist in the eval-audit-and-sweep skill. Anthropic published the skill with its "Picking the Right Model" workshop for the Code with Claude conference. Harness design concerns the code that sets up, runs and records each trial.

*What error does the checklist treat as central to harness design?*
It singles out conflation. Whenever an infra error, truncated response, broken tool, retry delay or similar non-model artifact is recorded in the same column as a genuine model result, the model is credited or blamed for the plumbing.

*Can the surrounding code make an agent look weak?*
Yes. The scaffold an agent runs in may lack a tool, impose an overly tight step or turn budget, give up on retries early, or use a prompt template that drops part of the context. From outside, each can look like a gap in capability. The checklist's advice, where practical, is to change the scaffold while holding the model fixed, or the other way round, so results are attributed to the right layer.

*Why compare the eval with production?*
Measuring a setup other than the one being shipped is a very common failure mode, according to the checklist. Claude is instructed to make an explicit diff of five things: the system prompt, the tool definitions, the model version, the temperature and any scaffolding.

*How should these settings be exposed?*
The eval's run entrypoint should take `model` as a top-level argument. Ideally it also accepts temperature, reasoning/thinking settings and the output-token cap. A model ID hard-coded in the call site means a refactor must come before the skill's Phase 2 sweep, which runs the eval across models and inference parameters.